**`cache_creation_input_tokens` of 0 on later requests**

`cache_creation_input_tokens` falls to 0 in Claude Messages API usage when a request reuses a system message that `cache_control` already cached and the cache lifetime (5 minutes by default) has not run out. No new entry is created in that case. The system message's full token count appears in `cache_read_input_tokens`, and `input_tokens` holds only the tokens of the user message, which sits after the breakpoint and stays uncached.